**Q: Do I have to go to some special screen to get a Claude whiteboard, or can I stay in my conversation?**

You can stay where you are. In any chat, ask Claude for a whiteboard and say what it's for. These requests all work as starting points:

- "Start a whiteboard to plan our product launch."
- "Put the options for this decision on a whiteboard, with the trade-offs of each."
- "Map this process on a whiteboard from start to finish."

Claude Whiteboards is in beta on Pro, Max, Ultra, Team, and Enterprise plans. On Enterprise it's off by default, so it first has to be turned on in Organization settings > Artifacts.